`httpx.Timeout(n)` does not cap the total time of a request, and neither does `timeout=(c, r)` in `requests`. When Python code receives Claude Managed Agents events over raw HTTP, both settings are per-chunk read timeouts that reset with every byte, so a connection that trickles data can block indefinitely. A real wall-clock limit for polling has to be tracked at the loop level:

```python
import time

start = time.monotonic()
while time.monotonic() - start < max_seconds:
    ...  # poll for events
```